**Comparison: two ways a subagent's tool call ends in an error result (Claude Managed Agents)**

An error tool result on a subagent's thread in a Claude Managed Agents (beta) multiagent session can come from a server denial or from a client interrupt. The two look similar in a log and lead to different thread behavior. A thread here is one agent's isolated event stream; the coordinator owns the primary thread, and subagents run in child threads.

**Denial under the `auto` permission.** The server evaluates the subagent's call and refuses it. Both the call's event and the error tool result are written only to the subagent's own thread stream. Calls that pause for approval are cross-posted to the primary thread, but denied calls are not, so a client reading only the primary thread never learns of them. The denial does not halt the subagent, which keeps running.

**Interrupt of a blocked thread.** The child thread is in `requires_action`, waiting on the client, when a `user.interrupt` reaches it. Every pending tool call on that thread is closed with an error tool result whose text is `"Tool execution was interrupted before completion. Please retry."` The server then emits `session.thread_status_idle` again, this time with `stop_reason: end_turn`. It does so directly, without sampling the model, so no model reply sits between the error results and the idle event.

| | `auto` denial | Interrupt on `requires_action` |
|---|---|---|
| Triggered by | The server | The client |
| Calls affected | The denied call | All pending calls on the thread |
| Thread afterward | Still running | Idle with `end_turn` |

The interrupt column describes ordinary child threads. A thread that belongs to a workflow run follows the separate dynamic-workflow interrupt rules.